**Q: Custom MCP client class in the Claude Academy "Introduction to Model Context Protocol" course: which methods are the essential ones?**

Two of them: `list_tools()` and `call_tool()`. In the course's Python client class, `list_tools()` gets all the available tools from the Model Context Protocol (MCP) server, and `call_tool()` executes one specific tool on that server. They match the two jobs that the application has for its client. It needs the tool list in order to send it to Claude, and it needs a way to run a tool when Claude asks for one. Both are `async` methods, and each one hands the work to the session, which is the MCP Python SDK's connection to the server.